**Q: Where in a Managed Agents session's JSON do I find the agent's tool setup and its permission setting?**

Look in `agent.tools`. The example response of the Claude API's beta Get Session endpoint (`GET /v1/sessions/{session_id}`) shows one entry there, a toolset whose type is `agent_toolset_20260401`:

```json
"tools": [
  {
    "configs": [],
    "default_config": {
      "enabled": true,
      "permission_policy": {
        "type": "always_ask"
      }
    },
    "type": "agent_toolset_20260401"
  }
]
```

That toolset has two parts besides its `type`. The `configs` field is an array, empty in this example. The `default_config` object holds `enabled: true` and a `permission_policy` of `{"type": "always_ask"}`, so the permission value is found at `default_config.permission_policy.type`.